**Continuous versus binary grades for a tradeoff**

A continuous grade reports a value on a range, while a binary grade reports only pass or fail. For a preference that is really a tradeoff, such as "shorter is better, but not at the cost of completeness", an eval of a Claude-powered app should prefer the continuous form. The binary form throws away the shape of the tradeoff. Choosing the continuous form gives up little, since a threshold can be applied to the values at any later point.